**`sub` is stable within one app and different across apps**

`sub` is the claim in a Sign in with Claude (beta) ID token that an app uses to look up a user's account. Its value is the same every time a person signs in to one OAuth app. Another app gets a different `sub` for that person, and this holds even for your own test and production apps. Look accounts up by `sub` rather than by email address. When an account already has the `sub`, the app starts its own session for the user.